**`./mcp-publisher publish`**

`./mcp-publisher publish` publishes a Model Context Protocol (MCP) server to the MCP Registry, which is currently in preview. In a GitHub Actions workflow it runs after the job has authenticated, for example with `./mcp-publisher login github-oidc`. It is the final step in both the OIDC and the personal access token example workflows.

```yaml
- name: Publish server to MCP Registry
  run: ./mcp-publisher publish
```